**Q: What's the outline of the default AIA in the aia-generation skill?**

The aia-generation skill belongs to the ai-governance-legal plugin in the anthropics/claude-for-legal repository on GitHub. Its default AI impact assessment (AIA) template, used when no house structure was captured for the team, opens with an executive summary and then runs through nine numbered parts:

1. System description
2. Affected parties
3. Data inputs
4. Decision-making and oversight
5. Accuracy and bias
6. Regulatory classification
7. AI policy consistency
8. Risks and mitigations
9. Recommendation

After the recommendation comes a closing "Cite check" notice, which warns that the regulatory citations have not been verified and must be checked before the assessment is certified or relied on.